**How a mod's shader file is laid out**

Coloring each pixel of a backdrop in the Desktop app's Code tab takes a per-pixel function plus a list saying which such functions to run. In a Claude Code mod (v2.1.326 or later for the `Shader` element), the per-pixel function is wrapped in `picture` to form a pass, and the list goes to `shader` as the default export, executed first to last. These helpers, along with math tools such as `mix`, `smoothstep`, `length` and `vec4`, and inputs such as `pointers` and `values`, come from `claude-code/shader`, which Claude Code supplies.

```typescript
import { mix, picture, shader, values, vec3, vec4 } from 'claude-code/shader'

const { warm } = values({ warm: [0, 1] })

const glow = picture(pixel => {
  const color = mix(vec3(0.25, 0.55, 1), vec3(1, 0.45, 0), warm)
  const alpha = 0.5
  return vec4(color * alpha, alpha)
})

export default shader({ passes: [glow] })
```